A developer at a school district is studying how Anthropic's teacher skills turn a lesson into files. She expected a separate build step for the teacher's plan and for each student worksheet, and she wants to know how many commands Claude actually has to run.

The answer is one. The `k12-lesson-differentiation` skill in the `anthropics/k12-teacher-skills` GitHub repository tells Claude to render all four Word documents with a single command, in the same turn:

```bash
bash scripts/render_all.sh differentiation.json "$OUTPUT_DIR"
```

The first argument, `differentiation.json`, is the already-written file that the documents are rendered from. The second, `$OUTPUT_DIR`, is the folder that the script writes into. One invocation produces the teacher plan and the worksheets for groups A, B and C. This applies on the skill's Word path, where each document is an editable Word file.